**Channel name rules** in the Claude Tag admin settings are patterns matched against Slack channel names. A rule can keep Claude out of matching channels, join Claude automatically to new public channels that match, or attach a bundle to every matching channel. A bundle is the set of connectors, domains, repositories, plugins, and instructions Claude uses where the bundle applies.